**Q: My CLAUDE.md has a line describing what each class does, plus a few reminders about good coding habits. A teammate says both should go. Why would they be a problem?**

Your teammate's view matches the update guidelines of the claude-md-improver skill, from Anthropic's CLAUDE.md Management plugin, at least where the descriptions only restate a name. The guidelines reject obvious code information, with this bad example:

```markdown
The `UserService` class handles user operations.
```

Their objection is that "The class name already tells us this." They also reject generic best practices:

```markdown
Always write tests for new features.
Use meaningful variable names.
```

Here the reason is that "This is universal advice, not project-specific."